A Managed Agents deployment (beta) can be created with AWS credentials rather than an Anthropic API key. The example curl call replaces the bearer token with SigV4 signing and these options:

```bash
--aws-sigv4 "aws:amz:$AWS_REGION:aws-external-anthropic" \
--user "$AWS_ACCESS_KEY_ID:$AWS_SECRET_ACCESS_KEY" \
-H "x-amz-security-token: $AWS_SESSION_TOKEN" \
-H "anthropic-workspace-id: $ANTHROPIC_AWS_WORKSPACE_ID"
```

It posts to `https://aws-external-anthropic.$AWS_REGION.api.aws/v1/deployments`, with the AWS region filled into both the host name and the signing string. This is the Claude Platform on AWS form of Create Deployment.